**Keeping Claude Code plugin commands in more than one folder**

A plugin author who wants to sort commands by category, hold experimental commands apart from stable ones, or load commands from a shared location needs Claude Code to look beyond the standard folder. Extra directories or files can be declared as one string or as an array of strings, and they supplement the default `commands/` directory without replacing it. The setting for this is `commands` in the plugin's manifest, `.claude-plugin/plugin.json`, which defaults to `["./commands"]`. A single extra location looks like this:

```json
{
  "commands": "./custom-commands"
}
```